Repeated approval prompts in unified Claude, the Claude Enterprise experience combining chat and Cowork, lead the helpdesk to different Organization settings depending on the symptom. If Claude continually asks the employee to approve actions, the thing to find out is whether Automatically approve mode is allowed. If the trouble is a connector, either blocked or requesting approval on each use, the places to look are connector policies and the state of "Always allow for connector tools".